A librarian who tinkers with Python wants Claude's test runs to stay on a short list of websites. The Browser Toolset Quickstart in anthropics/claude-quickstarts shows where such a rule goes. Its `run` script passes the browser toolset an example URL policy, named `example_policy` in `run.py` and `examplePolicy` in `run.ts`. The policy admits only the empty tab and http(s) pages on the hosts listed in `ALLOWED_DOMAINS`, subdomains included.

`ALLOWED_DOMAINS` is a comma-separated environment variable whose default is `example.com,iana.org`. When it is set but empty, it admits no host. To narrow the list to one host, he runs:

```bash
ALLOWED_DOMAINS=example.com python run.py "Open example.com and tell me the heading"
```

The example is not a production policy. The SDK guide "Running a browser toolset safely" covers what a real one needs.